Invalid tool calls, such as calls that lack required parameters, have two remedies on the Claude API. The first is to send the request again after writing more-detailed `description` values in your tool definitions, and this is the best approach during development. The second is to continue the conversation by answering the call with a `tool_result` block that has `"is_error": true` and states the problem in its `content`.